An office manager at a small architecture firm spends part of every week chasing signatures on client agreements. She already uses Claude for other work and wonders whether she could handle the signing side by typing what she wants in ordinary sentences.

The Claude marketplace lists a connector for this, called Zoho Sign. Its listing says that the Zoho Sign MCP Server lets AI assistants manage document signing workflows using natural language, and that the connector covers electronic signatures as well as the workflows around them. Natural language here means plain written requests, the kind she would give a colleague.

To use it, she opens the Zoho Sign page at claude.com/marketplace/plugins/zohosign and selects "Add to Claude", a link that opens in a new tab.